**Q: Why would a hedge fund administrator like Morgan Stanley Fund Services need AI agents? What problem are they aimed at?**

The problem is manual work that grows with complexity. Anthropic's December 18, 2026 article explained that at Morgan Stanley Fund Services (MSFS), which provides back-office operations for hedge funds, client-specific rules and exceptions add steps to the workflows teams navigate each day. Claude-powered agents can help handle those rules, investigate exceptions, and work through complex processes. As hedge funds become more complex, administering them typically requires more manual work, so MSFS is using agents to take on that work and serve clients faster as they grow. The agents MSFS was embedding at that date were powered by Claude Opus 5.5.